How long should a mid-conversation instruction stay visible to the model? If the answer is "until the next user message", the Claude API can handle the clearing itself. The developer adds an entry to `messages` with `role: "system"` and sets `clear_at: "next_user_message"` on it. Once a later user message is present, the API clears that entry. This beta capability depends on sending the header `mid-conversation-system-clear-at-2026-08-21`, and an entry built this way is known as a turn-scoped system message.